**The triage starter for Claude Tag**

The triage starter for Claude Tag is a rule saved for a whole Slack channel:

```text
remember for this channel: when someone tags you on a request, check whether it duplicates something already reported, answer it directly if the answer exists, and otherwise route it to the right owner with a one-line summary. Track recurring themes.
```

It asks Claude to look for duplicates, answer when an answer exists, route everything else to an owner with a brief summary, and follow recurring themes. As written, the rule applies when someone tags Claude on a request.